**Allowing SSH hosts can expose the provider token to them**

Before permitting SSH hosts in a Claude Desktop 3P deployment, know that the app can hand them the token it's currently using. That token comes from the user's sign-in to the organization's inference provider, as configured in the Enterprise Admin Console. As for storage, the user's own device is the only place where Claude Desktop keeps such tokens.